**Q: My coworker and I each made a Claude Code project for the same migration. Can I invite her to mine, or can we combine the two?**

Neither is possible. A Claude Code project (Projects is in public beta) is owned by a single user, and there is no way to share it with someone else. Merging isn't supported either: two projects can't be combined into one, and individual threads can't be moved or copied between them.

If the goal is for several people to give Claude work and steer it together, look at Claude Tag on Team and Enterprise plans. It puts Claude in your Slack channels, where anyone in the channel can assign work and everyone there sees it.